**Editing and testing a plugin command**

To change a command in one of Anthropic's financial-services plugins and try it out, a contributor opens the markdown file and edits it directly. The edit takes effect immediately. Testing follows by invoking the command with the `/plugin:command-name` syntax, where the plugin's name comes before the colon and the command's name after it. This edit-then-test routine is the development workflow described in the CLAUDE.md of the anthropics/financial-services repository.